**Advisor tool economics**

The advisor tool (beta, Claude Platform) aims for quality close to what the advisor model would deliver if it ran the whole task alone. The saving comes from where tokens are produced: the executor, the faster and lower-cost model doing the task, generates most of them at its own rates. Two limits apply. The benefit shrinks as the executor's capability approaches the advisor's, and outcomes vary by task, so measure the pairing on your own workload.